The company behind a recipe-planning app builds its product under a Claude Console organization, while its staff use Claude in Slack under a Claude Enterprise organization. A developer tried to cover both with one Terraform provider block, swapping credentials between runs.

These are two separate organizations, so each one gets a provider block of its own. The `anthropics/anthropic` provider supports this through its multiple identities: one block for the Claude Console organization and another for the Claude Enterprise organization.

Claude Tag, which covers the Slack side, belongs with the Enterprise block, because the Claude Tag API is a beta that only Claude Enterprise organizations can use. That block takes the Enterprise organization's ID in `organization_id` and needs an Enterprise Admin API key for that organization. A key from any other organization makes the provider stop.